An engineering manager has no written specification for the billing engine her team is porting. She asks what counts as correct behavior, and how she can trust the thing that measures it.

For behavior matching, the Claude Code Migration Kit treats the old code as the executable spec. What measures the port against it is the judge: either the existing tests, when they hit the public surface, or a portable parity harness built with `prompts/00b-judge-setup.md`. The judge is validated against deliberately broken code before it is trusted, and it is set up before Step 1 rather than at the end.

The manager should not switch it off between phases. The kit's README expects the judge to have been running for the whole migration, and it says in bold, "Keep it running until the end."